Support tickets at a bike-rental company are sorted by a Claude-powered classifier, and its developer has no script that pushes sample tickets through it and scores the answers. The Claude API skill's eval workflow, started with `/claude-api build-eval`, covers this gap. An eval there is a set of input examples, a way to run the app on each one, and a way to grade each output.

When a project has no runner to adapt, the starting point is `shared/evals/report/runner-scaffold.mjs`. The file is copied into the repo and three functions are filled in: `loadCases`, `runCase` and `gradeCase`, matching the inputs, the app call and the grading. It then runs with `node` or `bun`, whichever is on PATH. A project that already has a runner keeps its own instead of taking the scaffold.